An application that owns 25 custom Skills cannot hand all of them to Claude in one call. It has to select no more than 20, since that is the most a single Messages API request can include. The count applies per request, so a different call may list a different set. The limit belongs to the `container` parameter, where Agent Skills, the folders of instructions, scripts, and resources that extend Claude, are specified.